Picture a staging workspace and a production workspace in the same Claude Platform organization, where an admin attached a customer-managed key to production alone and that action started the records of Anthropic personnel viewing its data. Staging gains nothing from the change and receives no `anthropic_access` events in the Compliance API Activity Feed. Staging would be included if the whole organization had the feature on, that feature being Access Transparency.